**Output limits on Claude Opus 5.6: batch caps and the context window**

The `max_tokens` parameter bounds how many tokens a response can contain. Two limits interact with it differently on Claude Opus 5.6 than on earlier models: the cap for batch requests and the size of the context window.

Extended batch output is a beta feature, enabled by the `output-300k-2026-03-24` header, that lifts the batch `max_tokens` cap to 300,000. It works on Claude Opus 5.5, Opus 5, Opus 4.8, Opus 4.7, Opus 4.6, Sonnet 5.5, and Sonnet 5. Claude Opus 5.6 doesn't have it. A batch request to Claude Opus 5.6 that sets `max_tokens` higher than 128,000 returns an error whether or not the header is present. Such requests must ask for 128,000 tokens or fewer, and a workload that needs more output in a single turn should remain on the model it uses today.

The context window change matters to code written for Claude Opus 4.1. Unless the request carries the `model-context-window-exceeded-2025-08-26` beta header, Claude Opus 4.1 returns a 400 error when the input plus `max_tokens` is larger than the window. Claude Opus 5.6 accepts the request provided that the input fits. A response that then fills the window ends with the stop reason `model_context_window_exceeded`. The condition therefore shows up on the response, and the application needs a branch for it. In the Python SDK:

```python
response = client.messages.create(...)

if response.stop_reason == "model_context_window_exceeded":
    # Handle context window limit appropriately
    pass
```